# Decision guide: a blocked scan while setting up a plugin release pipeline

This guide covers the setup stage of a release pipeline built on the Claude Platform Plugins API. The version you want served (the one members should receive) has a content scan that is blocking it or has not finished. Bear one risk in mind throughout: if the plugin is not yet pinned, meaning held on a chosen served version, members can lose it after an upload.

## Wait or move?

With the scan still `processing`, waiting is an option: repeat the step **Check the scan of the version you want served** later. Uploading identical files again is not the way out of `processing`. If your own time limit has passed several times with no change, contact support. You may also move to another version in the meantime, as long as you do not do it by uploading the same files.

## Which version to move to

Stop at the first question you answer with yes. The version you land on becomes the version you want served.

1. **Does another stored version hold the content you want served?** Run the scan check on that version.
2. **Is the plugin unpinned, with a served version that the scan does not withhold?** Finish the setup using the served version. Send the new version afterward through the pipeline's steps for each new build.
3. **Neither?** Upload a new version and check its scan. If the result is the same and you have nothing more to change, contact support and do not upload again.

## If the result is `unknown`

A scan that is `completed` with `unknown` calls for storing a new version, so choose the route with the list above. A second `unknown`, with no edits left to make in the files, goes to support.